# How to resume a Claude Tag task that stopped partway

Claude Tag runs tasks in Slack channels and DMs when someone mentions `@Claude`. Each task runs in a session on a machine, the sandbox that Claude works in. Follow these steps when a session starts and then halts before finishing.

1. **Assume the thread is still usable.** For most mid-task messages the work remains, and the same thread carries on from the stopping point.

2. **Check whether it was a disconnect.** A message beginning "I got disconnected partway through and may not have finished" or "I lost my connection" is the case where something can go missing. Work that lived only on the machine running the session can be lost, so check the files and drafts from before the disconnect and ask Claude to redo whatever is absent.

3. **Read the end of an API server error message.** If it says Claude will retry automatically, you can wait. If it ends "and stopped after retrying. Mention me to continue.", no retry is coming. That ending appears in two situations: the automatic retries have run out, or the session isn't a thread session. Mention Claude in the same thread to resume.

4. **Recognize the two messages that always need you.** These never promise an automatic retry:
   - "The API request timed out and I stopped after retrying. Mention me to continue."
   - "An API server error cut my last response short, so it may be incomplete. Mention me to continue."

   With either one, mention Claude in the same thread. After the second, treat Claude's last response as possibly incomplete.